AWS Agents for DevSecOps, a Claude Code plugin for AWS Ops Agent and AWS Security Agent, connects to the Agent Spaces that the user already has. According to its Claude marketplace listing, the plugin respects all IAM policies, tool allowlists and integration settings that have been configured.